Lukas, a data analyst who also builds his team's agent host, fetched the main instruction file of a reporting workflow from an MCP server. He assumed that fetching it had switched the workflow on.

Under the MCP Skills Extension (SEP-2640, created 2026-04-23), fetching and activating are separate. The files of an Agent Skill are read with the standard `resources/read` method, and no skill-specific read semantics exist. That method is transport: it returns bytes to whoever asked. Reading a `SKILL.md` through it does not by itself activate the skill.

Activation happens only in the host's own skill-loading path, which Lukas needs to build. That path verifies the content against the skill's entry (from `skills/list` or `skills/get`), applies any required user approval, and opens the window in which the host is acting on the skill. The window lasts at least until the `SKILL.md` leaves the model's context.